**Q: I'd like to see what the new MCP protocol errors look like on the wire without sabotaging my own server. Does the Inspector ship anything that fails on demand?**

It does. The MCP Inspector repository's test config `test-servers/configs/modern-network-http.json` serves four tools, one per error class of the modern (2026-07-28) era. Each produces a real HTTP status plus a JSON-RPC error body:

- `trigger_header_mismatch`: HTTP `400`, `-32020`
- `trigger_missing_capability`: HTTP `400`, `-32021`
- `trigger_unsupported_version`: HTTP `400`, `-32022`
- `trigger_method_not_found`: HTTP `404`, `-32601`

Once the repo and its test servers are built, launch it from the repo root:

```bash
node test-servers/build/server-composable.js --config test-servers/configs/modern-network-http.json
```

Read the HTTP status in the Network tab and the typed error in the Protocol tab.